The `mcp-proxy` service in a Docker Compose deployment of the Claude Enterprise MCP tunnel stack takes its fields from `config/mcp-proxy.yaml`. In that file, `upstream` is a top-level key, and new lines are merged into it rather than placed under a second `upstream`. When `upstream.tls.ca_file` names a CA (certificate authority) bundle for verifying `https://` routes, the bundle is supplied to this service as a read-only bind mount.

```yaml
upstream:
  allowed_ips:
    - 10.0.0.0/8
    - 100.64.12.0/22
```